The queue worker of a PHP locksmith-dispatch service accepts a typed chat turn, checks its class, and sometimes rebuilds one from stored data. All three steps fail on the PHP SDK for API version `2026-10-21`, because no object is a `MessageParam` any longer. Each role has its own class.

A parameter or return type that names `MessageParam` makes PHP throw a `TypeError`, and `instanceof MessageParam` is false. The signature should list the three classes:

```php
function send(UserMessageParam|AssistantMessageParam|SystemMessageParam $message): void {}
```

The rebuilding step hits "Call to undefined method", which both `MessageParam::fromArray()` and `(new MessageParam())->withContent()` now throw. Those methods have to be called on a role's class, such as `UserMessageParam`, which sets `role` itself. The classes are in `Anthropic\Messages`.